**Q: I left the network settings out when creating my Managed Agents cloud environment. I assume it's locked down by default?**

That assumption is unsafe. In Claude Managed Agents (beta), an environment create request without `networking` might get `unrestricted` networking. Include `networking` in every create request, set its type to `limited`, and put only the hosts the agent needs in `allowed_hosts`. This Python value for `config` shows the shape:

```python
config = {
    "type": "cloud",
    "networking": {
        "type": "limited",
        "allowed_hosts": ["help.example.com"],
    },
}
```

Other SDKs spell the host list differently: it is `allowedHosts` in Java and PHP, and `AllowedHosts` in C# and Go.